Kenji's travel-itinerary planner passes its own database key for a traveler as `user_profile_id`, and every attempt to start a Claude billing link is refused before the approval page appears. The response body explains why. In Claude Platform OAuth, which is in beta and can change, the pushed authorization request (PAR) endpoint and the token endpoint normally answer a failure with JSON holding `error` and `error_description`.

Here `error` is `invalid_request`: a required parameter is missing or invalid. One such case is a `user_profile_id` that isn't an active user profile in the developer's organization, and real profile IDs begin with `uprof_`. A missing `state` or a missing PKCE challenge produces the same value, so Kenji should log `error_description` too. His parser also needs a fallback, since some responses, such as those during rate limiting or an outage, might not be JSON.